The snow-report writer at a ski resort runs in two places on AWS: a scheduled Lambda function and a pod on Amazon EKS. Its developer wants to know whether one way of signing in to the Claude API can serve both.

Workload Identity Federation (WIF) fits: the workload exchanges a signed identity token for Claude API access. AWS offers two ways to get that token. The first is to call the AWS STS `GetWebIdentityToken` API, the recommended path, which works wherever the workload has AWS credentials: Lambda, EC2, ECS and EKS. The second, on EKS, skips the STS call and reads a Kubernetes-projected service-account token directly from disk.

The projected token needs two fewer AWS configuration steps, but it works only inside a pod, so the Lambda function cannot use it. One shared method for both components means STS.